**Q: I'm new to this. After the ip-legal cold-start interview finishes, where do my answers end up on disk?**

The `cold-start-interview` skill in Anthropic's ip-legal plugin (claude-for-legal repository) writes your practice profile, the document describing your IP practice, to this path, creating parent directories as needed:

```
~/.claude/plugins/config/claude-for-legal/ip-legal/CLAUDE.md
```

Its structure follows the template at `${CLAUDE_PLUGIN_ROOT}/CLAUDE.md`. A second file depends on what you shared. If you gave the interview a portfolio export, the skill also seeds this file with the registrations extracted from that export:

```
~/.claude/plugins/config/claude-for-legal/ip-legal/portfolio.yaml
```